Quality assessment came first, and scaling, throughput and cost became the focus as the field of candidate models narrowed. To assess quality, people reviewed the AI-generated metadata in extensive evaluations that leaned heavily on a content operations department. This was the process followed by the team at Scribd, Inc. before it selected Claude to create metadata for user-uploaded documents, as described in Anthropic's case study.